**Code review: an allow-list configuration for Claude Managed Agents**

The change aims to let an agent in Claude Managed Agents (beta) use only agents that the team has listed. It relies on the `multiagent_20261001` type, so it will not work on Amazon Bedrock.

```json
{
  "multiagent": {
    "type": "multiagent_20261001",
    "subagents": {
      "type": "enabled",
      "inline_agents": { "type": "disabled" },
      "predefined_agents": ["agent_01J8XkN5uT3vHpLqRfWdY2", { "type": "self" }]
    },
    "workflows": {
      "type": "enabled",
      "inline_agents": { "type": "disabled" },
      "predefined_agents": [
        { "type": "agent", "id": "agent_01Lm4cV8yQ2tNs7XbKdR5h", "version": 2 }
      ]
    }
  }
}
```

**Coverage.** Any subagent or workflow agent is either predefined (created earlier and listed) or inline (unsaved, defined when work is handed out). Both kinds can appear under either setting, so disabling inline agents in both places meets the goal.

**The bare string.** `"agent_01J8XkN5uT3vHpLqRfWdY2"` means `{"type": "agent", "id": "agent_01J8XkN5uT3vHpLqRfWdY2"}`. Having no `version`, it resolves to that agent's latest version when this agent is created, and again when an update sends the list. If a fixed version is intended, use the object form with `version`, as the workflow entry does with version 2.

**The `self` entry.** It lets copies of this agent take on work. Configuration overrides supplied at session creation will apply to those copies and to the session's agent, but not to the two agents named by ID.

**A risk for later edits.** The `workflows` list has a single entry. Removing it while inline agents remain disabled produces a 400 error, because such a setting needs at least one listed agent, and updates are checked on the resulting settings.